Declaring that a named vendor caused a defect is commercially significant, and the declaration also sets off a hunt for an alternate source. For that reason, Anthropic's Claude for Manufacturing plugin does not let a supplier-caused determination act until a named person owns it. The checkpoint comes once step 2 has established root cause, and the `supplier-escape-to-alternate-source` chain labels it Gate 1.